**Q: What values should I put in the beta and version headers when I create a vault? I'm new to this and don't want to guess the dates.**

Follow Anthropic's own examples for `POST /v1/vaults`, the Claude API call that creates a vault (a store of credentials for agent sessions in the Managed Agents beta). They send these three headers:

```bash
-H 'Content-Type: application/json' \
-H 'anthropic-version: 2026-10-21' \
-H 'anthropic-beta: managed-agents-2026-04-01'
```

Notice that the two dates differ: the version is `2026-10-21`, while the beta value ends in `2026-04-01`. The same trio appears in the examples for the Claude API, Claude Platform on AWS and Google Cloud (Anthropic managed). What changes among those platforms is the URL, the authentication and, on AWS, an added `anthropic-workspace-id` header.